One runbook has to serve two teams at a toy company: the group with a design-brief assistant on Amazon S3, and the group with a supplier-email drafter on Google Cloud Storage. Both need to know what to do when a bucket flunks verification.

The step in question is the Admin API activate request for External Storage, the customer-owned storage of Enterprise Frontier Safeguards (beta). A failed check yields a 400 error with `storage_verification_failed`.

**Amazon S3:** `error.details.failed_checks` lists objects with `check`, `role` and `message`. Fix every listed problem, then call activate again. The `already_registered` check is the exception, with a separate fix.

**Google Cloud Storage:** Do what each `message` in `failed_checks` says. After applying the setup again, wait 10 minutes before resending. When a `message` says to create new External Storage, activate the new one instead.